**Q: What's actually on the quote my customer receives from Claude for Manufacturing, and whose formatting does it use?**

The customer-facing quote from the quote-build skill contains line items, prices, quantity breaks, lead time, a validity period, terms, and the assumptions and exclusions list. Terms cover payment, freight, packaging and liability. They appear as the customer stated them, or as the plant's standard where the customer never stated one.

The formatting is your own. The plugin treats a quote as a controlled document, so it uses the plant's template, captured when you ran the `onboarding` skill, and never the plugin's house style.